**A strict parser on the signing endpoint**

A developer at an event ticketing company is defining the input schema for an endpoint that a self-hosted Claude Managed Agents server will call. The endpoint is the assertion callback of the `oauth_exchange` credential supplier, which returns the signed statement that the server trades for a model gateway token. Her web framework rejects unexpected keys by default.

The server sends a `POST` request with this JSON body:

```json
{
  "version": 1,
  "purpose": "inference",
  "session": {
    "id": "sesn_011CZkZAtmR3yMPDzynEDxu7",
    "agent_id": "agent_011CYm1BLqPXpQRk5khsSXrs",
    "environment_id": "env_01595EKxaaTTGwwY3kyXdtbs"
  },
  "principal": {
    "issuer": "https://login.example.com/oauth2/default",
    "subject": "00u1a2b3c4d5e6f7g8h9"
  },
  "request_id": "req_011CSHoEeqs5C35K2UUqR7Fy"
}
```

Her schema covers `version`, `purpose`, `session` (with `id`, `agent_id`, and `environment_id`), `principal` (with `issuer` and `subject`), and `request_id`. She also turns off the strict check, because the callback should ignore fields that it doesn't know.